**Q: Is seconds saved enough for a Claude API latency result?**

No. Report seconds, quality and cost together for every result, because a reader who sees only the time can't tell what was traded for it.

There's one more requirement when a speedup depends on paying more. Show beside it what the changes that add no cost achieve by themselves. Say you tested three changes on a Claude API chatbot and one of them raises the bill. Present the result with the paid change next to the result from the two that add no cost, each with its seconds, quality and cost. The person deciding can then see how much of the gain the extra spending buys.